Copying raw logs into a repository is the wrong move if those logs fall under a retention policy that forces deletion, or if they hold PII that is not allowed in a repo. Either condition alone calls for a workaround: keeping only identifiers, having the owner anonymize a sample, or rewriting inputs synthetically. Both conditions have to be confirmed before a single record is pulled. In `/claude-api build-eval`, the eval-building workflow for Claude applications, this is called confirming that the data is usable in practice.